Eleven filters are given as the common ones for manual QA work in TestDino. Tags, the flaky flag, and automation status are among them, along with priority, severity, and status. The remaining five are search, suite, type, layer, and behavior. The list appears under "Common filters from the docs," meaning TestDino's docs, in the TestDino plugin's testdino-manual-tests skill.